An analytics developer wants his agent to pull company news from a database that his team already runs, and he is unsure what shape the function should have or what it should hand back. The Python Claude Agent SDK uses a fixed pattern for a custom tool, shown in Anthropic's agent-sdk-workshop guided demo:

```python
@tool(
    "search_company_news",
    "Search recent news coverage about...",
    {"company": str, "topic": str},
)
async def search_company_news(args: dict) -> dict:
    # your logic here — read a DB, call an API, whatever
    return {"content": [{"type": "text", "text": "..."}]}
```

The decorator supplies the tool's name, description and input schema. The function is `async`, receives one `args` dictionary and returns a dictionary. Its body can hold any logic, so his database query goes where the comment is. He puts the findings in the `text` field of the `content` list, and the SDK sends that result back to the model.